**An outdated publisher binary and the error it causes**

A GitHub Actions workflow that publishes an MCP server downloads a specific, pinned release of `mcp-publisher`, the tool that logs in to the MCP Registry and publishes to it. That release can be older than a given registry deployment supports. The registry is in preview, a stage in which breaking changes are possible before general availability. When the binary is too old for the deployment, the message to expect is "invalid audience". Seeing those two words therefore points to the `mcp-publisher` release selected by the workflow's `MCP_PUBLISHER_VERSION` variable.